**Q: How do I turn on Claude Science, and can I limit it to just our pilot scientists?**

The steps depend on the plan. On a Team plan, an admin turns Claude Science on under admin settings → capabilities.

An Enterprise plan takes three steps, in this order:

1. Create or edit a role that includes the Claude Science permission.
2. Assign that role to the pilot group.
3. Enable the capability.

Anthropic's Claude Science adoption roadmap explains that the Enterprise sequence scopes access to the pilot from day one rather than making it org-wide. On either plan, an admin has to enable Claude Science before any user in the organization can download it or sign in.